`SDKSessionWritesLostMessage` in the TypeScript Agent SDK reports that Claude Code couldn't save changes because the disk or disk quota was full. It requires Claude Code v2.1.317 or later. `error_code` is `"ENOSPC"` or `"EDQUOT"`. The `lost` array names what wasn't saved: `"transcript"`, `"global_config"` (the `~/.claude.json` file), or both. The optional `transcript_session_ids` lists the sessions whose transcripts lost lines. Free up space before the next run.

```typescript
type SDKSessionWritesLostMessage = {
  type: "system";
  subtype: "session_writes_lost";
  error_code: "ENOSPC" | "EDQUOT";
  lost: ("transcript" | "global_config")[];
  transcript_session_ids?: string[];
  uuid: UUID;
  session_id: string;
};
```